Customer-managed encryption keys (CMEK) with Azure Key Vault come with a different preparation step for each Claude product. On Claude Platform, you need a workspace that retains data. A new workspace is ideal, because existing data stays under Anthropic's key. On Claude Enterprise, some features turn off or change once CMEK is in use, so you should know which ones before you start the setup.